An IT administrator named Tomasz supports forty engineers at a logistics firm. He wants every one of them to run Claude Code under the same enforced configuration, and he had hoped to push it out from a server. The firm reaches Claude through Claude Models on Google Cloud (Anthropic managed), which is the Claude API run by Anthropic and accessed through a Google Cloud project.

Server-managed settings are among the features that Claude Code cannot use with this provider. The way to enforce settings for a team is managed settings on each machine. Tomasz therefore places a managed settings file on every developer's computer. That file can also hold the `env` block that selects the provider:

```json
{
  "env": {
    "CLAUDE_CODE_USE_ANTHROPIC_GOOGLE_CLOUD": "1",
    "ANTHROPIC_GOOGLE_CLOUD_PROJECT": "my-project-id",
    "ANTHROPIC_GOOGLE_CLOUD_WORKSPACE_ID": "wrkspc_01ABCDEFGHIJKLMN"
  }
}
```

He replaces the sample project and workspace IDs with the firm's own.